**Q: The Zoho WorkDrive connector for Claude is just a search tool, right? It finds files and that's it?**

No, search is only one of its abilities. According to its Claude marketplace listing, the Zoho WorkDrive MCP connector can search, access, organize, upload, and manage files and folders across WorkDrive. An AI assistant using it can therefore look for a file, open it, arrange files and folders, and add new material by uploading it. The listing names all five actions (searching, accessing, organizing, uploading and managing) for files and folders, and gives their scope as "across WorkDrive." Requests for these actions are made in natural language.